**I run pipeline every single week and I don't want to re-explain our stages to Claude Cowork each time. Is there a way to make it stick?**

Create a Cowork project from your working folder, meaning the folder on your machine that holds your pipeline export, last week's review doc and your stage definitions. With a project in Claude Cowork, your stage criteria, your instructions and memory stay attached, which suits a review that repeats weekly. The steps are short: collect the files in one folder, point Cowork at it, and make a project from that folder. Cowork reads from the folder and writes the scored sheet and review doc back to it.